# Field by field: reading an agent definition

The JSON below is a minimal body for `POST /v1/agents` in Claude Managed Agents, sent over raw HTTP with the beta header `anthropic-beta: managed-agents-2026-04-01`. A successful call returns an agent ID in the style of `agent_abc123`.

```json
{
  "name": "Coding Assistant",
  "model": "claude-opus-5-6",
  "tools": [
    {
      "type": "agent_toolset_20260401",
      "default_config": { "permission_policy": { "type": "auto" } },
      "configs": [
        { "name": "web_fetch", "enabled": false },
        { "name": "web_search", "enabled": false }
      ]
    }
  ]
}
```

**`name`** labels the agent, here "Coding Assistant".

**`model` and `tools`** sit at the top level of the agent request. A `system` prompt, absent from this minimal body, would sit beside them. Under this beta all three belong to the agent. A session that needs different values can override them through the `agent_with_overrides` form of its `agent` field, and the change lasts for that one session.

**`type: agent_toolset_20260401`** selects the agent toolset, to which the next two fields apply.

**`default_config.permission_policy`** is set to `auto`. With this policy a tool call may pause until you approve it. For an unattended run the right answer to a paused call is `deny`, and answering `allow` to all paused calls is never appropriate.

**`configs`** holds one entry per tool being switched. Both web tools, `web_fetch` and `web_search`, carry `"enabled": false`. Flip an entry to `true` only if the stated job requires the web. A broad role like "coding assistant" counts as general-purpose, so the tools stay off, and the user should be told how to turn them on.